**Moving design systems out of standalone Claude Design**

A single migration is enough to carry all of an organization's design systems from the standalone Claude Design site into Claude. Doing so leaves the original copies as they were in the standalone version until that version shuts, which Anthropic's October 8, 2026 announcement set for after its run through December 14. To start, a user opens the Artifacts page in Claude and clicks "Migrate team design systems."